Amazon Bedrock and Microsoft Foundry each come in two variants, and the variants differ in model support for progress updates, the beta Messages API feature that shows Claude's notes between tool calls. Amazon Bedrock lists five models, while Amazon Bedrock (bedrock-runtime) lists nine. Microsoft Foundry lists three models when hosted on Azure and nine when hosted on Anthropic. Claude Opus 5.6, for example, is on both nine-model lists and on neither of the shorter ones.